To find out programmatically which Workspaces belong to an organization, a developer sends a GET request to the path `/v1/organizations/workspaces` on the Claude API. Results come back page by page, with 20 items per page unless a different size is requested, and a `has_more` flag shows whether further results remain. This operation is named List Workspaces, and it belongs to the beta organization API.